Count the trust domains to know how many issuers to register when SPIRE workloads authenticate to the Claude API. SPIRE signs JWT-SVIDs, the tokens that carry a workload's SPIFFE ID, with keys belonging to one trust domain, and that domain publishes those keys through its own OIDC Discovery Provider. Three trust domains thus call for three registrations in Anthropic's Workload Identity Federation, each one a federation issuer. Rules follow ownership: bind every federation rule to the issuer whose trust domain the matched SPIFFE IDs come from.